# Pairing session: getting `record_order` called on Claude Fable 5.2

*Two developers are porting a Messages API order bot from Claude Fable 5. Its old requests set `tool_choice` to `{type: "tool", name: "record_order"}`.*

**Ines:** The new model ID gives me a 400 `invalid_request_error`. So does our token counting call.

**Tomas:** `claude-fable-5-2` rejects forced tool choice, both `{type: "tool", name: "..."}` and `{type: "any"}`, and the token counting endpoint does too. Claude Fable 5 took `auto`, `none`, `any` and `tool`. You can still send `{"type": "none"}` for a turn that must stay tool-free.

**Ines:** How do I get the call, then?

**Tomas:** Leave `tool_choice` at `auto` and mention `record_order` in the instruction. Add `strict: true` to the tool so the call fits your schema. If the tool had existed only to produce schema-valid JSON, JSON outputs would replace it.

**Ines:** At checkout the call is mandatory.

**Tomas:** On platforms that offer mid-conversation system messages, append one after the latest `user` turn. It names the tool, states that the call is required for this turn, and asks Claude to begin with it:

```json
{"role": "system", "content": "A call to record_order is required for this turn. Open your response with that call."}
```

Nothing earlier is edited, so prompt cache hits and thinking blocks for earlier turns remain valid.

**Ines:** Does `strict` work in every organization?

**Tomas:** No. With customer-managed encryption keys (CMEK), structured outputs aren't available for Claude Fable 5.2 or Claude Mythos 5.2, and that covers strict tool use and JSON outputs alike. There you take out `strict: true` and `output_config.format`, keep `auto` plus the instruction, and validate the tool input or output in your own code.